An app integration is the Claude Console record that registers an iOS or macOS app for App Attest authentication to the Claude API. An organization admin creates it on the App integrations page (`platform.claude.com/keys/app-integrations`) by clicking **Create app integration**. The form asks for a name, the workspace to bill for the app's usage, the Apple Developer Team ID, and one or more bundle IDs, up to a limit of 32.